**Numbers for a cost proposal**

*My manager wants measured figures before approving programmatic tool calling, plus some assurance that accuracy won't drop. What has Anthropic seen?*

Two figures are useful. In Anthropic's internal evaluations on a production Claude model, enabling the feature on a project-management agent benchmark with 75 tools lowered billed input tokens by roughly 38 percent, and task accuracy did not change. Across production Claude API traffic, requests with 10 to 49 definitions in the `tools` array typically save 20 to 40 percent of tokens.

Present both as reference points, since actual savings vary with workload shape. For context in the proposal: programmatic tool calling lets Claude call your tools from code in the code execution container, and it requires tool version `code_execution_20260120` or later.